An inventory of every limit a company faces on Claude Platform can't be completed from the organization rate limit listing alone, since Claude Managed Agents and other products beyond the Messages API and its supporting resources are left out of it. What the listing does hold is groups for models, for the Message Batches API and for the web search tool, and `group_type` in the query string narrows it to one of those types. The listing is served at `/v1/organizations/rate_limits` by the Rate Limits API, part of the Admin API.